**Customer B's ID sent through customer A's workspace**

Both IDs may be real and belong to your organization, but the request is still refused if the workspace is bound to customer A. On Claude Platform, a workspace can have one end customer's user profile attached, and inference through it then succeeds only with that profile's `uprof_` ID. Leaving the ID off gets the request rejected as well. The binding comes from setting `user_profile_id` when calling Create Workspace or Update Workspace, so look at that field when a workspace turns away requests for other customers.